# How Claude Tag signs in to AWS without access keys

A Claude Tag AWS role connection lets Claude work in your AWS account without storing an access key. Claude presents a short-lived identity token, signs in to an IAM role with it, and calls AWS with that role's permissions. The token names your organization and the agent making the request, where an agent is Claude's identity in one Slack channel. The role's trust policy decides which tokens to accept.

Three token values matter to the trust policy:

- **Issuer:** `https://identity.anthropic.com/agents`.
- **Audience:** `sts.amazonaws.com`, which is identical for every organization.
- **Subject:** `wimse://identity.anthropic.com/org/<your organization ID>/agent/` followed by one agent's ID. The part through `/agent/` is the Subject prefix, and the trust policy must require at least that much.

All organizations' tokens come from one issuer with one audience, so neither value distinguishes your tokens from anyone else's. Only the condition on the subject (`sub`) limits the role to your organization. When that condition matches on the prefix, it belongs under `StringLike` with a `*` in place of the final agent ID. Under `StringEquals` the prefix never matches, and a wildcard must never appear before `/agent/`.

A successful sign-in yields temporary credentials that are valid for 1 hour, the AWS default. Claude requests no other length, and the role's maximum session duration setting has no effect on it. What Claude can do during that hour depends on the permissions policy attached to the role, which should be least-privilege and sized to the work Claude will do. The check that verifies the connection needs no permissions.